**Helm 4.0.0 through 4.1.0 and the sandbox chart**

Helm 4.0.0 through 4.1.0 is the range of versions that the sandbox chart of self-hosted Claude Managed Agents can refuse. The condition is a Google Kubernetes Engine (GKE) cluster at version 1.36.3-gke.1767000 or later. When upgrading to release 0.20.0 on such a cluster, use either Helm 3 or Helm 4.1.1 or later.